**How GitLab is connected to Claude Tag**

GitLab access for Claude Tag rests on a GitLab user and a token, with no app involved. An admin gives Claude a GitLab user of its own, then adds that user's personal access token to Claude Tag as a connector. This differs from the GitHub setup: GitLab has no Claude app that could be installed there.